One paragraph, two destinations: Marcus, a strategy associate at a biotech company, has a note describing how Claude helped synthesize trial information. He plans to paste the same text into a full internal report and onto a slide, where it doesn't fit.

Adapting for the audience is the third step in drafting an AI diligence statement, the disclosure of AI's role and the author's accountability. Different audiences need different levels of detail. A statement in an internal strategy document might be brief, while one accompanying a regulatory submission should be thorough. The author asks the AI tool to adjust, as Marcus does here:

```
Can you create two versions of this AI diligence statement? One for the
full internal report (2-3 paragraphs with specific details about the
review process) and one shorter version for the executive summary slide
deck (2-3 sentences that capture the essentials).
```